**Q: I'm meeting a potential collaborator next week. A labmate said the scientific-problem-selection framework has you share the one-page summary in that setting. Is she right?**

She is. For collaborator conversations, Skill 9, the meta-framework of the scientific-problem-selection skill in Anthropic's bio-research plugin, advises sharing the 1-page summary produced in Skill 8 (Integration). It adds three more steps. Highlight where the collaborator's expertise fits, drawing on Skill 4, the parameter strategy work. Show the risk mitigation plan from Skill 2. Discuss the project's impact potential, which comes from Skill 3. In the workflow's deliverable package, the summary is the file `Summary_1page.pdf`.